A fleet-management dashboard lets an administrator register an outside tool server through a form, and the backend passes it on to Claude. The developer needs to decide which form inputs are mandatory and what to check before saving.

The backend uses the MCP connector, the beta feature that links the Messages API to remote Model Context Protocol (MCP) servers. Each entry in its `mcp_servers` array requires three string fields:

- `type`: currently only `url` is supported.
- `url`: the server's URL, which must start with `https://`.
- `name`: a unique identifier for the server.

```json
{
  "type": "url",
  "url": "https://example-server.modelcontextprotocol.io/sse",
  "name": "vehicles"
}
```

The backend can fix `type` to `url` itself. The form then asks for the address and the name, rejecting addresses without `https://` and duplicate names.